**Creating a memory on Claude Platform on AWS**

*We use Claude Platform on AWS. Can I reuse my `api.anthropic.com` curl command for creating a memory, or does it change?*

The JSON body and the `anthropic-version` and `anthropic-beta: agent-memory-2026-07-22` headers stay the same for this beta endpoint. The host and authentication differ. On Claude Platform on AWS, the request goes to a regional `aws-external-anthropic` host, is signed with curl's `--aws-sigv4` and `--user` options, and adds the `x-amz-security-token` and `anthropic-workspace-id` headers:

```bash
curl https://aws-external-anthropic.$AWS_REGION.api.aws/v1/memory_stores/$MEMORY_STORE_ID/memories \
    -H 'Content-Type: application/json' \
    -H 'anthropic-version: 2026-10-21' \
    -H 'anthropic-beta: agent-memory-2026-07-22' \
    --aws-sigv4 "aws:amz:$AWS_REGION:aws-external-anthropic" \
    --user "$AWS_ACCESS_KEY_ID:$AWS_SECRET_ACCESS_KEY" \
    -H "x-amz-security-token: $AWS_SESSION_TOKEN" \
    -H "anthropic-workspace-id: $ANTHROPIC_AWS_WORKSPACE_ID" \
    -d '{
          "content": "content",
          "path": "/P"
        }'
```

`$MEMORY_STORE_ID` is the `memstore_...` ID of the target store.